**Q: Here's my worry: our drug gives some people a dry mouth, so it may be pretty obvious who's on it. Does the NIH-FDA clinical trial protocol template have anything to say about that?**

It does, in Section 6.3 on randomization and blinding. The template acknowledges that blinding is sometimes attempted but known to be imperfect because the study intervention or control product has obvious effects in some participants. Its examples are dry mouth, bradycardia, fever, injection site reactions and changes in laboratory data. Identify such problems or potential problems in the protocol. If you have plans to assess their magnitude or manage them, describe those too, such as having endpoint measurements carried out by staff shielded from information that might reveal study group assignment. The template accompanies the clinical-trial-protocol skill in Anthropic's anthropics/healthcare GitHub repository.